**Incident review: a self-hosted environment did not confine the agent's web tools**

*What happened.* A team ran a Claude Managed Agents agent in a self-hosted environment and expected the sandbox's network setup to decide which sites the agent could read. The agent's answers drew on sites the team had never approved.

*Cause.* `web_search` and `web_fetch` do not run in the sandbox. They run on Anthropic's servers, so a self-hosted environment does not limit them, and neither does a cloud environment with `unrestricted` networking. The one environment type that constrains them is a cloud environment with `limited` networking, through its `allowed_hosts`. The agent had no domain lists of its own.

*Fix.* The team added lists to the tool entries in the `configs` of the agent toolset. In the Python SDK:

```python
tools=[
    {
        "type": "agent_toolset_20260401",
        "configs": [
            {
                "name": "web_search",
                "allowed_domains": ["docs.example.com", "arxiv.org"],
            },
            {
                "name": "web_fetch",
                "blocked_domains": ["ads.example.com"],
                "max_content_tokens": 50_000,
            },
        ],
    }
]
```

Search now reaches two hosts and nothing else, because `allowed_domains` names the only reachable hosts. Fetch uses `blocked_domains`, which names hosts it can never reach, and the same entry caps fetched page content with `max_content_tokens`.

*Open item.* Each tool holds its own list, so the search allowlist says nothing about fetch. With the config above, the agent's own list stops `web_fetch` only at `ads.example.com`. If fetch should stay on approved sites too, replace its `blocked_domains` with an `allowed_domains` list, since an entry takes one of the two.